A `5xx` from Create a plugin or Create a version in the Claude Plugins API leaves the outcome open: the upload might have been stored. A missing response means the same. The exception is `503` with `error_code: "registration_pending"`, which means the files were stored. A `404` almost never means stored, but when the IDs sent and the other `404` causes do not explain it, handle it as a `5xx`. Find out what was stored before resending. Those checks are reads, so the key needs a read scope along with `write:plugins`.